**Spelling update fields by language for Claude Tag domain entries**

Teams that edit a Bundle's allow and block rules from more than one language meet different spellings of the same update fields. The table maps each field of the Claude Tag API (beta, Claude Enterprise organizations only) to the SDK names that differ from it:

| API field | Different SDK names |
| --- | --- |
| `match` | C#, Go: `Match`; Rust: `request_match` |
| `action` | C#, Go: `Action` |
| `ports` | C#, Go: `Ports` |
| `methods` | C#, Go: `Methods`; Ruby: `http_methods` |
| `path_patterns` | C#, Go: `PathPatterns`; Java, PHP: `pathPatterns` |